The PDF Viewer plugin from Anthropic measures annotation coordinates from an origin at the top-left of the page. Its `/pdf-viewer:sign` command, which places a signature image on a PDF, offers a starting point in its tips: a typical bottom-right signature on US Letter sits at around `x: 400, y: 700`. The figure is approximate and is stated for that paper size.